The Notion connector in the Claude marketplace lists 24 tools. Every tool name begins with the prefix `notion-`. Three of them are:

```
notion-search
notion-fetch
notion-memory-search
```

The first two open the list in that order. The remaining names refer to pages, comments, databases, data sources, views, meeting notes and skills in a connected Notion workspace.